**Design note: a single usage report across child organizations**

*Goal.* A company has a parent organization and several child organizations that use Claude. It wants usage and cost for all the children in one report.

*Decision.* Use the Usage and Cost Analytics API, which is in beta. With Centralized Management, an API key that has the `read:analytics` scope and is created at the parent organization level can read usage and cost across the parent's child organizations in one report through that API. The design depends on three conditions: Centralized Management, the `read:analytics` scope, and creation of the key at the parent level.

*Fit across products.* The Usage and Cost Analytics API works for both kinds of organization. Claude Console organizations authenticate to it with an Admin API key (`sk-ant-admin01-...`) or another Admin API credential, while Claude Enterprise (claude.ai) organizations present an Analytics API key.

*Alternatives considered.* The Usage and Cost API is legacy and is not available to Claude Enterprise organizations. An Admin API key could not serve a Claude Enterprise parent organization in any case, since such a parent carries no Admin API keys and is not shown in Claude Console. The cost and usage endpoints of the Claude Enterprise Analytics API are legacy as well. They accept an Analytics API key and serve Claude Enterprise organizations, and Claude Console organizations cannot call them.